**Why the rest of a mod's `session.start` hook may not run in Claude Code**

If setup code in a Claude Code mod's `session.start` hook never executes, and an error like `"/focus" refused: it is the built-in /focus` was thrown, the cause is a name clash. The mod asked for a slash command name that a built-in command already uses, `$.command.register` threw, and a hook that throws is skipped, including everything after the failing line. The fix is a free name, and typing `/` in a session lists the built-in ones. Two precautions limit the damage from a clash: put command registrations at the end of the hook, or surround the call with `try` and `catch`.